**One retry, then an honest failure**

When a TRES Finance export leaves no report row behind, waiting for it is the wrong response, because an empty name lookup signals a silent failure and not a report still being built. The fix is to confirm that each param travels as a correctly typed variable, not an inline literal, under the exact names `exportName`, `exportFormat`, `currency`, `outputFormat` and `timestamp_*`. Only one re-trigger is allowed. After a second miss, the user is told it failed silently instead of the process looping forever. These instructions belong to `tres-report-create`, a skill in the TRES Finance plugin for Claude Code.